**Reading a screen where low effort beats high effort**

A single eval run that puts low effort ahead of high effort on the same Claude model may be showing noise. One measured model family produced that ordering, with a difference inside the roughly ±6 noise band, which makes it a tie. The token counts did differ: high effort used 1.7× as many. Since extra effort cannot be counted on to add quality, a staircase walk through the model × effort grid does not depend on it. The effort axis is described as only weakly monotone.